**Q: My Compliance API results don't match what an admin sees in Security Center on claude.ai. Is my integration broken?**

A mismatch alone does not mean that. Security Center is the heading of the page that the Security posture sidebar item opens. That page, the Security posture results endpoint, and the Activity Feed do not always show the same thing, because the endpoint's response leaves out some controls and some attestations. Controls are the recommended settings and practices being evaluated, and attestations are people's recorded statements about them.

Your code should not treat the response as a complete copy of the page. A control or attestation that is missing from the response may still appear on the page, and an attestation recorded in the Activity Feed may not appear in the response.